`context.attach` and `context.detach` from the OpenTelemetry Python package bracket an Anthropic Python SDK call that should carry `user.id` baggage. The attach call returns a token, and the `finally` block passes that token to the detach call. The baggage entry sets `user.id` on the request's Claude API spans, provided that the ID is opaque rather than an email address.

```python
from anthropic import Anthropic
from opentelemetry import baggage, context

client = Anthropic()

token = context.attach(baggage.set_baggage("user.id", "4f2a"))
try:
    message = client.messages.create(
        model="claude-opus-5-6",
        max_tokens=1024,
        messages=[{"role": "user", "content": "Summarize my order history."}],
    )
finally:
    context.detach(token)
```